Nadia, an administrator at a travel company on Claude Enterprise, has a terminal open and the ID of the Plugin version that members should get. She wants one command, with no SDK to install.

A curl call to the Update Plugin endpoint of the Plugins API does it. `$PLUGIN_ID` holds the ID of the organization-owned Plugin, and `$ANTHROPIC_API_KEY` holds an Admin API key with the `write:plugins` scope:

```bash
curl https://api.anthropic.com/v1/organizations/plugins/$PLUGIN_ID \
    -H 'Content-Type: application/json' \
    -H 'anthropic-version: 2026-10-21' \
    -H "Authorization: Bearer $ANTHROPIC_API_KEY" \
    -d '{
          "served_version_id": "pluginver_01KaZmQpRsTuVwXyZ2b4c6d8"
        }'
```

She replaces the `served_version_id` value with her own version ID. The command serves that version and pins it, and pinning cannot currently be undone.